**Serving a customer while their EFS application is in progress**

*One of our customers is applying to Anthropic for Enterprise Frontier Safeguards. How do we treat them in the meantime, and is there anything to check before we send them links?*

Serve them as a customer without Enterprise Frontier Safeguards (EFS) until you reach the final onboarding step, the one where you begin sending requests with their user profile ID through the workspace that fits them. That holds through creating the user profile, sending the application instructions, monitoring feature statuses, and setting up their bucket and key. There is one earlier check if yours is a non-promptable offering: find out which customers you can serve with EFS before any links go out.